The update operation for domain entries in the Claude Tag API changes which of Claude's network requests an existing entry matches. A domain entry is a rule in a Claude Tag Bundle that allows or blocks requests to the hosts it names. Three rules govern an update: an omitted field keeps its stored value, a list in the request overwrites the stored list in full, and the entry's ID doesn't change. The API is in beta, uses the beta header `experimental-claude-tag-2026-10-21`, and is available to Claude Enterprise organizations only.